Step 11 of `onboarding`, the first-run setup skill in the Claude for Manufacturing plugin (GitHub repository anthropics/claude-plugins-official), is where a plant's configuration gets recorded. The step tells Claude to show the full Plant context profile, write it once the user approves, and render the config profile page, an HTML page that serves as the plant's own readable record. Claude does not choose the layout: `reference/config-profile.md` fixes both the format and the field names.